**Q: Is the legal-clinic plugin's setup interview meant for any lawyer, say in-house counsel at a company?**

No. In Anthropic's claude-for-legal repository, the legal-clinic plugin's cold-start-interview skill (its one-time setup) opens with a short preamble that names its audience: "`legal-clinic` is for supervising attorneys setting up a law school clinic and onboarding students." The same preamble asks "Not your area?" and sends anyone outside that group to a different command:

```
/legal-builder-hub:related-skills-surfacer
```

The skill tells Claude to show this preamble first, before the interview starts, and to keep it to 3-4 short lines.